**`claude-office-snipped-results` cleanup**

`claude-office-snipped-results` is a local Claude for M365 store that can hold content left by an earlier add-in version. That content is deleted when the user starts a new chat, deletes all chats, or opens a saved conversation, and the first time in a new chat that Claude moves content out of its working context or asks for it back. In Excel, PowerPoint, and Word on macOS, the add-in can delete the entire store when storage quota runs out. Saved conversations are unaffected, because each holds its own copy of that content.